Inference hooks file checks (beta, Claude Enterprise), which send details of claude.ai uploads to an AI security server, share configuration with prompt checks. The endpoint, the signing secret and the **Failure handling** setting are the same for both. **Failure handling** determines what happens when the server doesn't answer. Shadow mode, the rollout percentage and **Limit by role** also apply to file checks.